**When should search results go straight into the user message?**

*New to RAG on the Claude API. When would I put `search_result` blocks in the user message rather than return them from a tool?*

Choose top-level content on the Messages API when you already hold the material before the request goes out. A `search_result` block wraps your text with a source and title so Claude can cite it, and four situations fit placing it in the user message: your own search infrastructure has pre-fetched the content, you cached results from an earlier query, an external search service supplied the passages, or you are testing and developing. Returning the blocks from a custom tool serves the dynamic case, where the tool fetches content at runtime.